Of the two ways to implement the Claude API's browser use tool, the SDK's browser toolset class is the one to start with in Python and TypeScript. The class is in beta, and the tool runner, the SDK's beta helper for tool use, can drive it. The second way is manual: declare `{"type": "browser_toolset_20260801"}` in `tools`, then handle each of Claude's browser calls in your own code and return the results yourself. In both cases the browser is one that your application runs.